A craft brewery's stock tool is described only as "gets keg info" and returns a full HTML page. Claude's restocking script has trouble parsing it.

The script uses programmatic tool calling on the Claude API (`code_execution_20260120` or later), so Claude deserializes each result in code inside a code execution container. Three design habits help: describe the output in detail, with JSON structure and field types; return machine-readable data such as JSON; and send only the necessary data, which minimizes processing overhead.

```json
{
  "name": "get_keg_stock",
  "description": "Returns a JSON array of objects with beer (string) and kegs_left (integer).",
  "input_schema": {
    "type": "object",
    "properties": { "taproom": { "type": "string" } }
  },
  "allowed_callers": ["code_execution_20260120"]
}
```

The tool then replies with a compact string like `[{"beer": "Porter", "kegs_left": 3}]` and drops the markup, navigation and unused columns.